**I started setting up litigation-legal from inside a project folder and got a warning about being "project-scoped." What is that about, and do I have to fix it?**

That is the install scope check in the plugin's `/cold-start-interview` skill, which runs before the orientation. If the working directory is inside a project rather than your home directory, the skill warns once that the plugin may be project-scoped, meaning it can read only files in the current directory. You are asked to confirm one of two routes. You can continue with project scope and move files into that folder, or you can pause and reinstall user-scoped, following QUICKSTART.md, so it can read documents from places such as Downloads, Documents or Dropbox. When the working directory is your home directory, the check is skipped silently.